The README of Anthropic's Enterprise Search plugin illustrates three workflows with made-up examples. One finds when a decision was made, another catches up after time off with a weekly digest, and the third finds an expert on a topic based on message history and doc authorship. The commands shown, in that order, are:

```
/enterprise-search:search when did we decide to switch to Postgres?
/enterprise-search:digest --weekly
/enterprise-search:search who knows about our Kubernetes setup?
```